**Monthly export broke after we downgraded its role**

*We moved our reporting job on Claude Models on Google Cloud (Anthropic managed) from Claude Admin to Claude User, and every usage and cost call now fails. What happened?*

The downgrade removed the two permissions behind those reports. Google Cloud IAM checks one permission per route and returns an HTTP 403 error when the caller lacks it:

```text
GET /v1/organizations/usage_report/messages   usageAnalytics.list
GET /v1/organizations/analytics/usage         usageAnalytics.list
GET /v1/organizations/analytics/cost          costAnalytics.list
```

`roles/claude.user` (Claude User) has neither `usageAnalytics.list` nor `costAnalytics.list`. Of the three predefined roles, `roles/claude.admin` is the only one that includes them. Granting that role on the Google Cloud project restores the permissions that the job needs.